The Zoom plugin's S2S (Server-to-Server) OAuth with Redis example, in anthropics/knowledge-work-plugins, is tested in three steps. Redis is started in Docker on port 6379, the Express app is started with `npm start`, and the users endpoint is called with curl after `API_BASE_URL` is set to the app's host on port 8080.

```bash
# Start Redis
docker run -d -p 6379:6379 redis

# Start app
npm start

# Test endpoints
API_BASE_URL="http://YOUR_API_HOST:8080"
curl "$API_BASE_URL/api/users"
```